**`session_state.messages`: two forms of assistant content**

`session_state.messages` is the conversation history in Anthropic's Python customer support chatbot for the Claude API, and its assistant entries take two forms. The turn in which Claude requests a tool is stored with the entire list of content blocks:

```python
self.session_state.messages.append(
    {"role": "assistant", "content": response_message.content}
)
```

A reply intended for the customer is stored as a plain string, taken from the first block of type `"text"`:

```python
self.session_state.messages.append(
    {"role": "assistant", "content": response_text}
)
```